**`"registryType": "pypi"`**

`"registryType": "pypi"` identifies a PyPI package in the `packages` array of `server.json`, the description of a Model Context Protocol (MCP) server that the MCP Registry uses. It appears with an `identifier` such as `database-query-mcp`. The registry, which is in preview, currently supports only the official PyPI registry at `https://pypi.org` for this type.

```json
{
  "registryType": "pypi",
  "identifier": "database-query-mcp",
  "version": "1.0.0",
  "transport": { "type": "stdio" }
}
```